**Q: So my skill sometimes makes something from scratch and sometimes changes something that already exists. How would I actually write that fork so Claude gets sent to the right instructions?**

Anthropic's anthropics/financial-services repository shows this case in `workflows.md`, the workflow patterns reference of its skill-creator skill. It is the example of a conditional workflow, the pattern for tasks with branching logic:

```markdown
1. Determine the modification type:
   **Creating new content?** → Follow "Creation workflow" below
   **Editing existing content?** → Follow "Editing workflow" below

2. Creation workflow: [steps]
3. Editing workflow: [steps]
```

Step 1 is the decision point. It determines the modification type with two bolded questions, each followed by an arrow to a named workflow. The branches then appear below as their own numbered items, 2 for creation and 3 for editing, with `[steps]` standing in for each branch's instructions.